A copy of NVIDIA OpenShell's policy advisor guide ships with one of Anthropic's claude-quickstarts examples. It is NVIDIA's own text, two files reproduced unmodified from `crates/openshell-supervisor-process/src/skills` as that path stood in the OpenShell v0.1.2 release. Anyone looking for the copy will find it under `managed-agents/self-hosted-sandboxes/openshell-policy`, the quickstart that sets a signed ceiling on each agent's network access, in the directory named `sandbox/openshell-skills`.